# The Headline Result of an Eval Hill-Climb

Hill-climbing on an eval means improving a Claude-powered app in rounds: run a fixed eval, read the failures, change the codebase, and run again. The cases are split in two. The train set holds the cases read during iteration, and the test set stays held out. The `/claude-api hillclimb` workflow ends with a report whose lead figure comes from the test set.

That lead figure has three parts: the test score at baseline, the test score at the winning round, and the delta between them. Each score carries its own confidence interval. Gains on the train set appear as supporting detail and are never the claim.

A delta can be positive and still be within noise of zero. Two signs show this: the confidence intervals overlap, or a paired test over cases is not significant. Either way, the report says so plainly and recommends against merging. A candid statement that the score did not move, followed by what to try with more budget, serves the user better than a marginal gain dressed up as a win.

Below the headline sits the per-round table. Each row gives the round, a one-line description of the change, the train score, the test score, and the guardrail columns with their ratios to baseline. Guardrails are the metrics watched so that they hold while the goal metric moves. Deltas that clear noise are flagged. The others are greyed out or suppressed, which draws the reader to real movement.

Read down the train and test columns together and they trace the generalization gap over time. When the two drift apart round over round, the report states the divergence in words.